Input token management is the first group of levers in the Claude Cookbook's guide to latency on the Claude API. Latency is a function of how many tokens the model has to process, so the simple move is to send fewer of them on each call. If every input token is necessary, the next best option is to store them server-side. Prompt caching stops the same prefix from being reprocessed, and message threads avoid resending the conversation on every call.